**Q: I use JetBrains Rider rather than Visual Studio. The Dx Reporting plugin's report layout skill works for Rider too, correct?**

Correct, and the skill's name says as much: `devexpress-visual-studio-rider-report-design`. In the Dx Reporting plugin for Claude, this skill is for creating and modifying DevExpress `XtraReport` layout code in both Visual Studio and JetBrains Rider. Its marketplace description covers writing and editing `*.Designer.cs` files, the `InitializeComponent` structure, bands and controls. The plugin also contains an agent, DevExpress Report Designer Expert, that addresses report layouts in the same two IDEs.